A junior analyst at a small advisory firm has worked out the discount rate for a valuation, and her manager says it looks off without saying why. She wants a short list of places to check.

The dcf-model skill in Anthropic's anthropics/financial-services repository, which builds discounted cash flow (DCF) models in Excel, names five common errors in calculating WACC, the weighted average cost of capital:

- Mixing book values and market values in the capital structure.
- Incorrectly using equity beta instead of asset (unlevered) beta.
- Applying the wrong tax rate to the cost of debt.
- Using an incorrect risk-free rate; the skill says the current 10-year Treasury must be used.
- Failing to adjust for a net debt versus a net cash position.

She can test her WACC calculation against each item. The skill counts these among the most common errors and says to re-read its error lists before starting any DCF build.